A team that restores its database backup and goes back to 0.17.x faces both waiting periods at once. With a 7-day limit, a week must pass after the restore, and the self-hosted Claude Managed Agents deployment must also be upgraded beyond 0.17.x. A team on a later release that only redeployed has neither wait. These two checks, release version and time since a restore, govern when idle cleanup, which deletes idle sessions' `/workspace` files, may come back on.